Status `400` on the Compliance API's Access Transparency transparency log endpoints (beta) points either at the request or at account setup. Request causes are an empty or unavailable `anthropic-version`, a malformed `organization_id`, an `organization_id` omitted with a parent-organization key, an unknown query parameter, or an invalid value for one of the endpoint's own parameters. Setup causes are a Compliance API that is not enabled, or one enabled for your organization but not its parent while the key covers the whole parent organization.